**Getting faster Opus 5.6 or Fable 5.2 responses through Agent Platform**

Teams that reach Opus 5.6 or Fable 5.2 through Google Cloud's Agent Platform can lower latency in Claude Code by paying more per token, provided their installation is recent enough. From Claude Code v2.1.322 the option works with Fable 5.2, and from v2.1.354 it also works with Opus 5.6. Anyone working in Claude Desktop's Code tab should expect standard speed from Opus 5.6 on this provider. The feature is called fast mode.